Enterprise Frontier Safeguards (EFS), a system for detecting sophisticated misuse of AI, is operated by AWS when it runs on Amazon Bedrock. Once the customer connects its own Amazon S3 bucket, prompts and responses stay within the AWS boundary, in storage the customer controls. Findings go to the customer's own team. According to Anthropic, neither Anthropic nor AWS retains the customer's data.